A newly hired head of legal at a nonprofit has no past dismissal memos on file and wants to know what the write-up will look like. The termination-review skill in Anthropic's employment-legal plugin (claude-for-legal repository) normally matches the format of the seed termination memos, the team's earlier memos referenced in the plugin config. With none available, it uses a default template. The work-product header, which differs by user role, comes first. After the jurisdiction, reason and planned date, the headings cover the bottom line, high-risk flags with an escalation line, jurisdiction requirements, severance and release, and documentation. The Go / No-go call follows:

```markdown
### Go / No-go

[Clear to proceed | Proceed with changes below | Hold — escalation pending]
```

A checklist for term day closes the template.